**I'm tired of approving each file change while prototyping with the Agent SDK. Is there a mode that only lets edits through?**

The Claude Agent SDK's `acceptEdits` permission mode fits that. It automatically approves file edits, and it also approves filesystem operations such as `mkdir`, `rm`, and `mv`, as long as they are inside your working directories. Note that this includes deleting and moving files, not only changing their contents. In Python:

```python
from claude_agent_sdk import ClaudeAgentOptions

options = ClaudeAgentOptions(
    permission_mode="acceptEdits",
)
```

Some requests aren't auto-approved, including paths outside those directories, writes to a protected path, and `rm` or `rmdir` on a recognized critical path. Bash commands that aren't filesystem operations still need normal permissions.